**Q: We like Claude jumping in across the channel, but there's one discussion where we want it silent. Can I hush it there without changing everything?**

Yes, Claude Tag can be quieted in a single thread, and there are two ways to do it. One is to send this message inside the thread itself:

```
@Claude only respond when I @-mention you.
```

The other is to post `!mute` in the thread, which quiets that thread only. If you used `!mute` and want Claude contributing there again, `!unmute` reverses it. Either method targets just the thread you use it in, so Claude's untagged replies elsewhere in the channel aren't switched off.